`ArtifactRetrieveResponse` is the Claude Compliance API object that carries artifact version metadata for `GET /v1/compliance/apps/artifacts/{artifact_version_id}`. It holds metadata only, so the artifact body is not part of it. The object has eight fields:

```
id: string
artifact_type: string or null
claude_chat_id: string
created_at: string
md5: string
size_bytes: number
title: string or null
version_id: string
```